A teacher has a trip-planning chat running on her laptop and wants to put it online so that her colleagues can use it for a field trip. The app is the road trip planner quickstart (`managed-agents/roadtrip-planner` in the anthropics/claude-quickstarts repository), a Next.js chat built on Claude Managed Agents.

It is not ready for that as shipped, because the demo has no user accounts. Its cookie ties one browser to one Managed Agents session and nothing more, so the README says to run it on localhost. Anyone who forks it should keep its three built-in protections: the check that a session belongs to this app, the check that every `/api/*` request comes from the app's own page, and the check of the `model` override against the picker's list. Before the app is exposed beyond her machine, real authentication has to go in front of all four routes.